Aiko, who automates reports for a museum, expects a tool on her MCP (Model Context Protocol) server to hand back a single string to her Kotlin client. Reading `.text` on the result doesn't work, and she is unsure what to pass along to Claude.

With the MCP Kotlin SDK, `callTool` returns a `CallToolResult`, and its `content` is a list of blocks of differing types. The Kotlin MCP client tutorial narrows that list to `TextContent` first and only then reads the text:

```kotlin
result.content.filterIsInstance<TextContent>().joinToString("\n") { it.text }
```

Only text blocks are forwarded to Claude. MCP blocks and Anthropic blocks have different shapes, so any other kind needs converting before it can be sent; this line simply leaves them out. The tutorial targets protocol version 2025-11-25, supported by the latest stable Kotlin SDK, and won't connect to servers that accept only 2026-07-28.